Two conditions signal that a way of working is ready to be saved in Claude: the person knows how they want the task done, and they want Claude to do it that way every time. When both hold, the approach can become a skill, a package that Claude loads and applies automatically. The task may be small or large, since Skills handle plain formatting rules as well as full workflows that gather data from several sources, analyze it and produce a report.